**Is there a substitute for low temperature in Claude API `2026-10-21`?**

No replacement setting exists. Consistency that came from turning sampling down on a model that accepts non-default values, such as Claude Sonnet 4.6, disappears when the request moves to API version `2026-10-21`, where sending the parameter returns a 400 error and sampling uses the defaults. A developer either accepts default sampling by dropping `temperature` from the request, or leaves that request on API version `2023-06-01` so the lowered value keeps applying.